Three steps of a ten-step recipe have been printed when the stream from the Claude API is interrupted. The cooking app now holds real text, but it does not hold the full answer. Any application that streams from the Claude API, including one built on the Anthropic TypeScript SDK, may end up with incomplete content this way. Treating such content as possibly unfinished, and writing code for that outcome, is the best practice known as handling partial responses.